**Code review: a draft for the Claude Code page of the Enterprise Admin Console**

An admin proposes this JSON for **Organization settings > Products > Claude Code**, the page that accepts settings in the `managed-settings.json` format:

```json
{
  "autoMemoryEnabled": false,
  "claudeMd": "Run the test suite before you propose a commit.",
  "disableMobileSimulatorTools": true
}
```

**Scope.** With Claude Desktop 20.24353.0 or later, all three keys also take effect in Claude Desktop, and that includes values saved before the update.

**`autoMemoryEnabled`.** The value `false` switches off Claude Code's own memory in Code sessions on the computer.

**`claudeMd`.** Claude treats this text as instructions in Code sessions on the computer, so word it as an instruction.

**`disableMobileSimulatorTools`.** With `true`, Claude doesn't get its iOS Simulator tools. Confirm that the mobile team agrees.

The author also asked about three later additions.

**An announcement.** From the same Claude Desktop version, `companyAnnouncements` appears in the Code tab. SSH sessions don't show it.

**Marketplace lists.** With `strictKnownMarketplaces` and `blockedMarketplaces`, Claude Desktop 20.24353.0 or later refuses a disallowed plugin marketplace at the moment a user adds it. The lists don't remove a marketplace that the user already added. Its plugins still work in the Claude tab, although Code sessions on the computer stop loading them. In the Code tab, a computer's own managed settings can replace the lists.

**Hooks and a status line.** These need the closest reading. Both `hooks` and `statusLine` run commands on the developer's computer, and Claude Code shows no question to the developer beforehand. Any value already saved for either one applies once a developer has Claude Code 2.1.336 or later. Look for such values on the **Claude Code** page and in every group's policy.